**`roles/cloudkms.admin` and the Cloud KMS API in CMEK setup**

`roles/cloudkms.admin`, or an equivalent, supplies the Google Cloud permissions needed to set up customer-managed encryption keys (CMEK) for Claude Platform, Claude Enterprise, or Claude Models on Google Cloud (Anthropic managed). The person doing the work must be able to create key rings, create keys, and set IAM policy on them. The Cloud KMS API also has to be turned on before setup starts.